**Apart from research tools, what does legal-clinic connect to out of the box?**

Slack and Google Drive. The `legal-clinic` plugin (Claude for Law School Clinics) in Anthropic's claude-for-legal repository ships with these two general connectors, listed in its `.mcp.json` file. The Slack connector can search messages, read channels and find discussions. The Google Drive connector can search, read and fetch documents. These general connectors are separate from the plugin's legal research connectors, CourtListener and Descrybe, which are the ones that give citations a traceable source tag.